Andre is a colorblind game developer. Some of the colors in Claude Code's terminal interface look alike to him, and he has been fiddling with his monitor's color controls to pull them apart.

The `theme` setting controls Claude Code's interface colors, and it includes two colorblind-friendly themes: `dark-daltonized` and `light-daltonized`. Andre can put his choice in his Claude Code settings:

```json
{
  "theme": "dark-daltonized"
}
```

If he prefers to choose from inside a session, he can pick a theme with the `/theme` command instead of editing a file:

```text
/theme
```

Screen reader mode, the opt-in plain-text interface for VoiceOver and NVDA users, isn't the right tool here. Someone who needs a colorblind-friendly palette rather than speech sets `theme`.